**Connecting Claude Tag to Datadog, Amazon and Google Cloud services**

Only Datadog's read and query API routes are available to newly created Datadog connections in Claude Tag, and four more Datadog sites have presets: US3, AP1, AP2 and US1-FED. For Amazon services, there are presets for Amazon CloudWatch, CloudWatch Logs and Amazon SNS, while Google Cloud Monitoring and Cloud Logging have presets too. Those five sit in an access bundle's Credentials tab in Claude Tag admin settings. The Claude Code changelog lists all of these changes under version 2.1.275.